**Q: I'd call it a conflict only when two edits collide. If one side removes a memory and the other edits it, is that handled differently on self-hosted Claude Managed Agents?**

That case is a conflict too, because deleting counts as changing. In a self-hosted sandbox (beta), the term covers any memory that changed in the memory store and also in the sandbox since the previous sync.

For a store attached with `access: "read_write"`, the worker, which syncs the store with the sandbox's files, settles the conflict at its next sync. If the store's copy changed, the store's version wins over a local edit or a local deletion. If the store deleted the memory while the sandbox changed it, the worker recreates the memory from the file.